**Q: Is there somewhere in the claude-api skill's eval report that shows what changed in `v2` and why, or do I have to dig through git?**

The full report viewer, built by `build-report.mjs`, shows it when you have more than one variant. Click a non-baseline row such as `v2` in the Summary table, and a diff drawer opens with that variant's diff and its rationale. If the drawer opens empty, the variant's `change.md` / `change.patch` files are missing, so add them and rebuild the report. Before handing `report.html` to anyone, click every non-baseline row in turn, since each one should show both a diff and a rationale.